Priya administers laptops for a logistics firm whose developers use Claude Desktop on 3P, the app running in third-party mode. Auto mode, where Claude decides which actions need approval, has no way of knowing that the firm's internal Git host is friendly territory, and she has been emailing each developer instructions for telling it so.

The managed-configuration key `autoModeRules` does this centrally. It is an object, available since version 6.28899.2, that tells Auto mode what the organization trusts and adds rules for what it blocks and allows. Priya writes it the way she would write the value of `autoMode` in Claude Code's settings, in at most 16,384 characters:

```json
{
  "environment": ["$defaults", "Our Git host git.example.com is trusted"]
}
```

The leading `$defaults` keeps the built-in rules. A model applies these rules, so they are not a boundary.